**Reviewing a pull request that gates our customers' Enterprise Frontier Safeguards access on `programs.edc`. Approve or send back?**

Send it back, because it reads the wrong field. On a Claude Platform user profile, `programs.edc` reports Enterprise Data Controls, which a platform can't offer to its customers. It therefore doesn't apply when you offer Enterprise Frontier Safeguards (EFS).

The field the author wants is `programs.efs` (`Programs.Efs` in C# and Go), returned when you retrieve the customer's profile with `GET /v1/user_profiles/{id}`. Its `status` is `pending`, `active`, or `rejected`, and its `features` object says what the approval covers. While reviewing, confirm that the code retrieves the profile and doesn't read it from a list, where `programs.efs` is `null`.